An app integration, the Claude Console record that registers an app for App Attest authentication with the beta Claude for Foundation Models Swift package, belongs to exactly one workspace. That workspace is billed for the app's usage, and the choice can't be changed after creation. App Attest also doesn't work in a workspace where Anthropic Human Review is turned off.